**Does hiding the thinking make Claude think less?**

*A colleague says that if we set `display` so no readable thinking streams, the model skips its reasoning and we save that time. True?*

That's a misreading. On the Claude API, the `display` field of the thinking configuration only decides what streams during the thinking phase. With nothing readable streaming, the thinking still runs in full. What can start sooner is the final text that follows it, and that is the only part that moves.

Turning thinking off is a separate lever, one of the tradeoffs that exchange dollars, capability or answers for seconds. To see what the display choice gains you, measure time to first text and time to finish, plus the time until the user first sees anything.